**Auto mode in Claude Desktop on 3P**

Auto mode is a mode of Claude Desktop on 3P in which a safety classifier reviews the actions Claude takes. When the classifier judges an action risky, it blocks that action. The mode needs a model that supports it. Administrators control whether it is offered with the `autoModeEnabled` configuration key, and they can give the classifier their organization's own allow and block rules with the `autoModeRules` key.